A backend developer named Kwame is writing the failure handling for a script that edits his company's Claude Code settings, and he wants a complete list of the specific errors to branch on.

The beta Claude Code Managed Settings API defines five error codes. Four come with HTTP status 400:

- `cmek_feature_unsupported`
- `rbac_group_order_limit_exceeded`
- `settings_document_limit_exceeded`
- `settings_history_limit_exceeded`

The fifth, `rbac_group_managed_settings_not_found`, comes with HTTP status 404. Since four errors share a status, Kwame needs the `error_code` to tell them apart. Each error also has a `details` object of a matching type that carries the same code. For `cmek_feature_unsupported`, the type is `BetaCMEKFeatureUnsupportedErrorDetails`, and the `details` object looks like this:

```json
{ "error_code": "cmek_feature_unsupported" }
```